**Briefing: JPMorganChase Extends Claude Code Beyond Engineers**

*What was announced.* On November 9, 2026, Anthropic published an article titled "JPMorganChase expands Claude Code to more employees across the firm." It said that JPMorganChase was rolling out Claude across the firm and that the rollout was reaching more employees beyond engineers. The article was filed under the Enterprise category, with Claude Code as its product.

*Commercial and Investment Bank.* According to Anthropic, work in this business moved into production faster, meaning that it reached live use sooner. The firm took the capacity that this freed and redeployed it against its business priorities.

*Infrastructure and operations.* The teams that run JPMorganChase's infrastructure and operations used Claude Code for three named jobs: monitoring, alerting and root cause analysis, which is the work of tracing a problem back to what caused it.

*Security.* Anthropic said that the firm's security team used Anthropic's frontier models to find and fix vulnerabilities faster. This work had been described before: Anthropic said it first wrote about it in Project Glasswing.

*Two details to keep apart.* The operations work is attributed to Claude Code by name, while the security work is attributed to "our frontier models," Anthropic's phrase for its own models. Each of these statements is Anthropic's account of the deployment as it stood on November 9, 2026.